Midway through an afternoon of refactoring, a backend engineer notices that every add-on her company set up in Claude Code has vanished at once: no custom commands, no drawings. The transcript shows:

```text
hooks: mods that run in the hooks worker are off for this session: it crashed 3 times
```

Installed Claude Code mods share one worker thread, called the hooks worker. This line means the worker stopped three times and Claude Code couldn't pin the stops on any single mod. It therefore unloaded every mod that isn't built in, and mods installed by her organization were unloaded with the rest. The line shows up in the transcript in every interactive session, so she doesn't need a debug log to see it.

To get the mods back, she runs `/reload-plugins` at the Claude Code prompt, which loads them again.